**After I ship SEO changes, how does Rampify show whether they worked?**

The Rampify plugin for Claude measures results in three ways. The first is Google Search Console performance. The second is conversions by goal, and this one comes with a condition: it works with Rampify's tracking script. The third is campaign tracked links; the plugin's tool list includes `create_campaign` and `create_tracked_link`. Connecting Search Console to Rampify is optional, and it is that connection that adds the performance data.